**I want Claude Desktop to keep less configuration on disk. I assume I push `disableLocalConfigCache` through MDM like the other keys?**

That one isn't deployed through MDM. Claude Desktop v2.7032.0 (2026-09-22) added `disableLocalConfigCache`, a setting that keeps only your organization ID and restrictions on disk, and it is set in the Claude admin console only. The other keys from that release, such as `keepAwakeEnabled` and `inferenceIdpOidc`, came with an MDM key name for plist or registry deployment and a JSON equivalent for local-file or bootstrap configuration. For `disableLocalConfigCache`, make the change in the Claude admin console.